The log lines `cannot create the memory store's folder` and `the worker host must make this mount path writable` appear together on a Claude Managed Agents self-hosted worker, the SDK process that runs tools and mounts memory stores on your infrastructure. They mean that the user running the worker can't create directories under `/mnt/memory`. Create the path and give that user ownership of it, replacing `<worker-user>` with the account name:

```bash
mkdir -p /mnt/memory && chown <worker-user> /mnt/memory
```